`tool_use` is the `stop_reason` a Claude API response carries when Claude wants to call a tool; the application executes that tool and continues the exchange. Its companion value, `pause_turn`, appears in agentic flows and means the model paused and can be resumed. Neither value marks a finished answer, unlike `end_turn`, which reports a natural finish. Python code can group the two:

```python
work_continues = response.stop_reason in ("tool_use", "pause_turn")
```

The follow-up differs between them, since only `tool_use` asks the application to execute a tool.